One Claude model tier meets an eval's required score and the tier beneath it falls short. It is tempting to read the second result as proof that the first was sound, but it carries no such information: the lower tier's miss leaves open whether the upper score was luck. A cost search over model tiers and effort levels thus cannot rely on its downward move to uncover the error. In the model × effort cost walk, that hidden error is called a false pass.